**I run a small wealth advisory practice and live in about four different systems all day. Does Anthropic have anything built for advisors specifically?**

It does, and it is called Claude for Financial Advisors. The offering lets financial advisors connect Claude to the systems they depend on, in four categories: custodians, portfolio platforms, CRMs (customer relationship management systems), and planning tools. Alongside those connections, Claude for Financial Advisors includes skills tailored to the daily work of a financial advisor. So there are two parts to it: links from Claude to the tools you already use, and skills written for the advisor's job.